**Q: I'm scoping refusal handling across several services that use Claude. Which scenarios have worked examples I can assign to the team?**

Claude Platform's refusals and fallback examples cover four patterns, each with a sample and its result:

1. **Retrying on another model in your own code:** detect the refusal, send the request to a second model, and keep the conversation there.
2. **Streaming with server-side fallback:** show text as it streams, mark where another model takes over, and find the model that answered.
3. **Recovering from a rejected fallback credit retry:** step down through simpler retries when the Claude API rejects a credit token, without running server tools twice.
4. **Retrying refused batch requests:** find the refusals in a batch's results and send them to another model in a second batch.